Moving from one client's matter to another in Anthropic's corporate-legal plugin (claude-for-legal repository) comes down to rewriting one line in the practice-level CLAUDE.md:

```
Active matter: <slug>
```

Before making that edit, Claude is instructed to check for the file `matters/<slug>/matter.md`; when it is missing, the user is offered `/corporate-legal:matter-workspace new <slug>` to create the matter. Afterwards the user sees a summary of matter.md as a check that the intended matter was selected. The matter-workspace skill's subcommand for all of this is `/corporate-legal:matter-workspace switch <slug>`.